**I figured webhook secrets were URL-safe base64, so that's how I decode our Inference hooks secret. Verification fails. Wrong decoder?**

Most likely, yes. The signing secret for Inference hooks, available to Claude Enterprise organizations, uses the standard base64 alphabet with `+` and `/`. So does the signature in the `webhook-signature` header. Whenever the secret includes either character, which is true most of the time, a URL-safe decoder produces the wrong key bytes.

Check the prefix as well. Only the part after `whsec_` is the secret, so strip that first. In Python, where `secret` is the full string:

```python
import base64

key = base64.b64decode(secret.removeprefix("whsec_"), validate=True)
```

The resulting `key` is what your AI security server passes to HMAC-SHA256.